To build lesson plans on a state's academic standards and on evidence-based curricula, a teacher using Anthropic's Claude for Teachers can link Claude to an outside curriculum source. According to Anthropic, the connection opens up standards from all 50 states for Claude to draw on while planning. The source that provides this access is Learning Commons.